# Declaring what environment a skill depends on

Some Agent Skills only work in a particular setting. One may target a product ("Designed for Claude Code (or similar products)"), another may need tools and connectivity ("Requires git, docker, jq, and access to the internet"), and a third may need a runtime ("Requires Python 3.14+ and uv"). The Agent Skills format lets the author state such needs in a frontmatter value of 1 to 500 characters. A skill without special requirements, which is the usual case, should leave it out. The optional `SKILL.md` field for this purpose is `compatibility`.

```yaml
compatibility: Requires Python 3.14+ and uv
```